**`CLAUDE_CODE_USE_MANTLE` in commerce-agents**

`CLAUDE_CODE_USE_MANTLE=1` sends the Agent SDK runtimes of Anthropic's commerce-agents repository to Mantle, an AWS Bedrock endpoint. Credentials are drawn from the AWS standard chain, and model ids are `anthropic.` ids. Two variables are optional: `ANTHROPIC_BEDROCK_MANTLE_BASE_URL`, and `CLAUDE_CODE_SKIP_MANTLE_AUTH`, which is set to `1` when a gateway signs the requests.

```python
from shopping_agent_sdk import make_options

options, toolset = make_options()
options.env.update({"CLAUDE_CODE_USE_MANTLE": "1"})
options.model = "anthropic.your-served-model"
```